# How plugin auto-update works in Claude Code

Claude Code installs plugins from marketplaces, which are catalogs of plugins, and it can keep those plugins current through a background pass called auto-update. In an interactive session, the pass is tied to your first message. After you send it, Claude Code waits a random delay of up to ten minutes, refreshes every marketplace that has auto-update on, and updates the plugins installed from those marketplaces on disk.

Not every marketplace takes part. When no `autoUpdate` setting has been recorded for a marketplace, the default applies. It is on for Anthropic's official marketplaces such as `claude-plugins-official` and for marketplaces added from claude.ai. It is off for `knowledge-work-plugins`, for `first-party-plugins`, and for most other marketplaces. An individual plugin can also be passed over: auto-update skips any plugin whose marketplace entry declares a `headersHelper` command.

Updating files on disk and loading them into a session are separate steps. To bring the new versions into a session that is already running, run `/reload-plugins`. If you do nothing, they load by the next time you start Claude Code.

The gap matters for a copied plugin, one that runs from a cached copy under `~/.claude/plugins/`, because the version names the plugin's cache directory. After such a plugin updates mid-session, four kinds of component still point at the previous version's path: hook commands, monitors, MCP servers, and LSP servers. A reload moves three of them. `/reload-plugins` switches hooks, MCP servers, and LSP servers to the new path, while monitors change over only after the session is restarted.